**Q: I'm new to this. What does crm-autopilot look at on my Salesforce deals, and what would it point out to me?**

Deals are `Opportunity` records in Salesforce, and the `crm-autopilot` skill in Anthropic's small-business plugin reads fields including these:

- `Name` is shown to the owner and fuzzy-matched against the email subject or meeting title.
- `StageName` discrepancies are flagged, and the stage is never changed.
- `Amount` is flagged if a recent email or meeting implies a change.
- `CloseDate` is flagged if it is in the past on an open opportunity.
- `NextStep` is read, with updates proposed during cleanup.
- `OwnerId`, displayed as `Owner.Name`, is shown and never changed.
- `IsClosed` serves as the filter for the open pipeline.